# How to read a profile's Google-managed data controls

This procedure retrieves the encryption keys and storage buckets that a Claude API user profile has for Claude on Google Cloud's Agent Platform, along with the status of each region.

**1. Find the profile ID.** The `user_profile_id` path parameter takes the ID of the user profile, which begins with `uprof_`.

**2. Add the beta header.** Get Google-Managed Data Controls is a beta endpoint, so every request must send `google-managed-data-controls-2026-09-01` in the `anthropic-beta` header. Two more headers, `anthropic-version` and `anthropic-workspace-id`, are optional.

**3. Send a GET request.** The request line and beta header are shown here, with authentication omitted:

```http
GET /v1/user_profiles/{user_profile_id}/providers/google/data_controls
anthropic-beta: google-managed-data-controls-2026-09-01
```

**4. Skip any creation step.** There is nothing to provision before the first read. Every user profile already has one `BetaGoogleManagedDataControls` object, returned with `type: "google_managed_data_controls"`. The object supports reading and updating only. It cannot be created, and it cannot be deleted.

**5. Record the label value before setting up buckets.** The response includes a string named `bucket_label_value`. Every bucket set up for this profile must have that label value. It never changes, so a value read once stays correct for buckets that are set up for the same profile later.

**6. Inspect the two controls.** The `cmek` field holds the key settings and the `storage` field holds the bucket settings. Check the `type` of each, which is `enabled` or `disabled`, before reading the per-region details.